Tomás has just inherited a shopping assistant prototype and needs to draw, for his manager, which parts run where and where the store's real catalog will plug in.

The prototype uses `shopping_agent_sdk` from Anthropic's `anthropics/commerce-agents` repository, and it has two halves. The Claude Agent SDK starts the Claude Code CLI, which runs the loop, handles caching and provides a `Skill` tool that reads `.claude/skills/<flow>/SKILL.md`. When a store tool is needed, the CLI makes `mcp__storefront__*` calls into Tomás's own process. There, `shopping_tools.py` is an in-process MCP server built over `ShoppingToolExecutor`, and `agent.py` holds `make_options()`, which builds the options, and `run_turn()`, which sends and collects. At the bottom sits the `StorefrontBackend`. By default it is `MockRetail`, a mock store; in production it is the deployment's own implementation, which is the slot Tomás marks on his drawing.